A utilization review nurse named Devon keeps four browser tabs pinned all day: one for physician identifiers, one for diagnosis codes, one for coverage information and one for procedure codes. He copies values from each prior authorization packet into them by hand and wonders whether Claude could handle that round of lookups.

The Prior Auth Review sample skill for Claude runs initial checks in these same areas when it digests a request packet. Its checks include:

- NPI Physician Registry
- ICD-10 Lookup
- CMS Coverage Database
- CPT Codes

All of these results are to be verified by a human reviewer, so Devon's job shifts from performing each lookup to confirming what the skill found. As it is a sample meant for customization, he should review its README.md file before use and edit the skill to match how he works.